**My PDF's key figure is a bar chart with no data table. Retype the numbers first?**

*Years ago I learned that language models ignore pictures in documents, so I've been describing charts by hand before calling the Claude API.*

You can ask about the chart directly. With Claude's PDF support, which all active models have, every page is converted into an image, and Claude gets that image together with the text extracted from the same page. That page image is why requests for insights on charts, diagrams and other non-textual content work. Send the PDF in a `document` content block and follow it with a question such as "What trend does the bar chart show?" Since this depends on Claude's vision capabilities, the usual limitations of vision tasks apply.